**Is auto mode's classifier different on Bedrock, Vertex AI or Foundry?**

*We run Claude Code through Bedrock, and a colleague says auto mode there uses different classifier defaults than on the Claude API. Is that still the case?*

That information predates Claude Code 2.1.236. In that release, on August 19, 2026, the auto mode classifier on Bedrock, Vertex AI and Foundry was switched to the same defaults it uses on the Claude API, and those defaults include severity-scored classification. The same alignment was made for setups where telemetry is disabled. On 2.1.236 or later, then, these platforms and telemetry-off installs share the Claude API's classifier defaults; `claude --version` tells you which version you're running.